At a drone-mapping company, the engineers' coding setup already pairs the company's own encryption key with zero retention. A developer building a flight-log summarizer on the API plans to copy that pairing into a single workspace.

The pairing doesn't carry over, because the rule differs by product. The coding setup is on Claude Enterprise, where an organization can use customer-managed encryption keys (CMEK) together with Claude Code zero data retention (ZDR). The summarizer runs on Claude Platform, where CMEK and legacy zero data retention (Legacy ZDR) can't share a workspace.

On Claude Platform, the key can go on a workspace with **Standard data retention** (30 days) or on one that uses Enterprise Frontier Safeguards (EFS). EFS is in beta, is itself ZDR, and accepts a key. Either way, retention can't be turned off in that workspace once the key is attached.